The `earlierNames` value matters to self-hosted Claude Managed Agents deployments on Kubernetes that were first installed at release 0.15.0 or earlier, when the name `cma-onprem` stood where later releases have `cma-server`. Set to `true` in the server values file, it makes your objects keep their earlier names through every upgrade. Two things fall outside its reach: the `cma-server` namespace and the `cma-server-image` image.